# Organization-wide plugin controls in Claude Code

A Claude Code plugin can execute arbitrary code on a developer's machine with that developer's user privileges. Each person can review a plugin before installing it, but an organization that wants the same rules for everyone has an administrator enforce them through managed settings.

Managed settings offer five plugin controls: marketplace allowlists and blocklists, force-enabled plugins, switching off the `--plugin-dir` and `--plugin-url` flags together with the `CLAUDE_CODE_PLUGIN_DIRS` variable, a limit on hooks, and a block on plugins from members' claude.ai accounts in terminal sessions. Three of them are examined below.

**Marketplace sources.** A marketplace is the catalog that Claude Code fetches a plugin from, and its source is where it was added from, such as a GitHub repository or a directory. An administrator can allowlist sources or blocklist them. This governs where plugins come from and says nothing about how an individual plugin behaves, because a marketplace's name doesn't tell you what each plugin in it does.

**Force-enabled plugins.** Source lists restrict what people can install. Force-enabling works in the other direction: the administrator uses managed settings to turn a chosen plugin on for the organization.

**Hooks.** A hook is a shell command that runs at a point in Claude Code's lifecycle, such as before or after a tool call. Managed settings can limit hooks to two origins: managed settings themselves and force-enabled plugins. Once that limit is active, force-enabling a plugin also decides whether its hooks fall inside the allowed set, so an administrator should read the plugin's `hooks/hooks.json`, which holds the command each hook runs, before forcing it on.